**Sanitizing inputs and logging skill use**

Scripts bundled with a custom skill for Claude take inputs, and those inputs should be sanitized inside the scripts. Separately, a record of how a skill is used supports compliance, so skill usage should be logged. The Claude Cookbook notebook "Building Custom Skills for Claude" includes both practices in its security considerations, naming the input rule Validation and the logging rule Audit Trail.